A federation issuer in Anthropic's Workload Identity Federation (WIF) registers an OIDC identity provider with your organization, and its ID starts with `fdis_`. The issuer's `jwks` field controls how Anthropic fetches the provider's signing keys. That field is a discriminated union, an object whose `type` selects its shape, with three types: `discovery`, `explicit_url` and `inline`. A `jwks` value of the first type:

```json
{"type": "discovery"}
```